**Two features, two designs**

Ingrid leads development at a travel company that is adding two Claude features: a help box on the baggage page and a trip chat for anything about a journey. Her team can't predict each traveler's question and is debating who should run the article lookup.

With the Claude API, an app either searches first and sends the results with the question, or gives Claude a search tool so that Claude requests searches. The choice is usually made per feature, with one test: can one search find everything that the feature's questions need?

For the baggage box ("Can I bring a second carry-on?") it can, so searching first is faster because it takes only one request. For the trip chat ("My flight was canceled. Can I get a refund, and does my hotel booking change too?") it can't, so letting Claude search gives answers that cover the whole question.